**Programmatic tool calling and strict tools**

Programmatic tool calling is a form of tool use in the Messages API in which Claude writes code that calls your tools. As of October 2026, it can't use strict tools. A strict tool is one whose definition sets `strict: true`, so that the input Claude writes for it matches the tool's `input_schema`. The two features therefore can't be combined on the same tool.